**Q: I just installed `mcp-publisher` for the MCP Registry and nothing obvious happened. How can I tell it worked?**

Ask it for help:

```bash
mcp-publisher --help
```

A correct install prints the heading "MCP Registry Publisher Tool", the usage line `mcp-publisher <command> [arguments]`, and a list of commands: `init`, `login`, `logout`, `publish`, `status` and `validate`. The check is the same whether you used Homebrew or a pre-built binary.

For detail on one command, put `--help` after its name, following the pattern `mcp-publisher <command> --help`. For example, `mcp-publisher publish --help` gives more information about the command that publishes `server.json`, your server's metadata file, to the MCP Registry (currently in preview).